Code review falls to Lars on a small analytics team, and he is tired of queries squeezed onto two lines with tables called `a`, `b` and `c`. He wants to know what style to expect from queries that Claude drafts. The `/write-query` skill, part of the Data Analyst plugin in Anthropic's knowledge-work-plugins repository, lists four readability rules. Comments should explain the "why" for non-obvious logic. Indentation and formatting should be consistent. Table aliases should be meaningful short names rather than just `a`, `b`, `c`. Each major clause should go on its own line. Lars can use the same four points as a checklist when he reads a query produced through `/write-query`, asking for instance whether an unusual filter carries a comment that gives its reason.